An on-call engineer named Priyanka has written a small local service that receives continuous integration failures. It parses them correctly, but she doesn't know which line of code hands a failure over to Claude.

Her service can act as a Claude Code channel, an MCP server that Claude Code spawns as a subprocess and that pushes events into the session. Channels are in research preview, and Team and Enterprise organizations have to enable them explicitly. To send an event, she calls `notification()` on the `Server` instance from `@modelcontextprotocol/sdk`, named `mcp` in this TypeScript example:

```ts
await mcp.notification({
  method: 'notifications/claude/channel',
  params: {
    content: 'build failed on main: https://ci.example.com/run/1234',
    meta: { severity: 'high', run_id: '1234' },
  },
})
```

`content` is the message Claude reads, and `meta` adds optional labels. The server must also declare the `claude/channel` capability and connect over stdio.